A site reliability engineer sees heartbeats from her company's proxy for Claude Code refused with status 400, while a teammate reports `Required update to continue:` in a message that names the agent proxy.

Both point to updating the self-hosted Agent Proxy, which means updating its Claude Code; the proxy changes version only when it restarts. For runners (which run sessions) behind a running proxy, order matters: update every copy of the proxy first, then the runners. Replacing a running runner interrupts its sessions.

One warning applies beforehand. If the secrets file has an `identity:` entry, a newer proxy can allow cloud calls the current one refuses, including AWS writes and secret reads. Limit that entry's hosts and the cloud identity's grants first, and set `SELF_HOSTED_AGENT_PROXY_BLOCK_DANGEROUS_CLOUD_CALLS`.